**`/clear` after two failed corrections**

In Claude Code, `/clear` starts the conversation over. It's the recommended move once you've corrected the same thing twice and the result is still wrong. Follow it with one new prompt that folds in what the failed attempts taught you. That combination works better than a third correction almost every time, since another correction mostly adds to a conversation already holding two failed attempts that Claude keeps re-reading.